Cited findings, reported back after a whole legal task has been carried out autonomously, are what one part of the GC AI plugin for Claude delivers. The work it takes on from start to finish in GC AI may be uploading documents, running a review playbook, or asking grounded questions. The Claude marketplace listing for the plugin names this component gc-ai-analyst.